`/add-commerce-flow` and `/author-commerce-evals` each write eval cases, at different scopes. `/add-commerce-flow` writes the first cases for the single flow it adds to an existing agent. `/author-commerce-evals` builds the eval suite itself, which means the runner, the first cases against your own catalog, and a replay gate for CI (continuous integration). The two commands belong to the Claude Code plugin of Claude for commerce, an open-source blueprint for shopping and merchant agents on Claude.